**Code or environment? Where to put Anthropic SDK tracing settings**

A developer configuring OpenTelemetry spans for the Anthropic SDK has two places to put settings: arguments to the client, or environment variables. The two overlap only partly.

| Option (Python name) | Environment variable | Default |
| --- | --- | --- |
| `traces.content_mode` | `ANTHROPIC_OPEN_TELEMETRY_TRACES_CONTENT_MODE` | `metadata_only` |
| `traces.max_content_bytes` | `ANTHROPIC_OPEN_TELEMETRY_TRACES_MAX_CONTENT_BYTES` | 0.75 MB |
| `propagation` (not in C#) | `ANTHROPIC_OPEN_TELEMETRY_PROPAGATION` | On |
| `open_telemetry` | `ANTHROPIC_OPEN_TELEMETRY` | On |
| `conversation_id` | None listed | None |
| `tracer_provider` | None listed | The registered provider |

The first two rows shape span content. Setting the mode to `content` puts prompts and responses into spans, and the byte option changes how much content each span may hold.

Mixing the two places for one client needs care. A client that receives `open_telemetry` overrides that option's environment variables as a whole, down to the nested keys. The same holds for `openTelemetry` in TypeScript, Java and PHP, `OpenTelemetry` in C#, `option.With…()` in Go and `.open_telemetry()` in Rust. Consider a Python client whose dict sets only the content mode, running on a host that defines `ANTHROPIC_OPEN_TELEMETRY_TRACES_MAX_CONTENT_BYTES`. Its spans use the 0.75 MB limit, because a key missing from code reverts to its default.

Disabling spans works from either side. The variable form is `ANTHROPIC_OPEN_TELEMETRY=false`. In code, Python uses `Anthropic(open_telemetry=False)`, Go uses `option.WithoutOpenTelemetry()`, and Rust uses `.open_telemetry(false)`. A common motive is that another library traces the SDK already.